To archive a stored Claude Managed Agents agent and record when that happened, a Java program makes one call and reads one field from the response. The time of archiving comes wrapped in an `Optional`, which is why code writes `archived.archivedAt().orElseThrow()` to get at it. The `archived` object is the result of the SDK's beta method `client.beta().agents().archive`, called with the ID of the agent.

```java
var archived = client.beta().agents().archive(agent.id());
var archivedAt = archived.archivedAt().orElseThrow();
```